Imports into Claude Code bring over no MCP servers when an organization's managed settings permit only plugin-provided ones, that is, when `strictPluginOnlyCustomization` is set to `true` or to a list containing `mcp`. Items other than MCP servers still arrive if you use `/import`, which prints the restriction message once per server it attempts. Selecting servers from Claude Desktop gets every one of them listed as not imported, with that restriction as the stated reason, from `claude mcp add-from-claude-desktop`.